**Full list of agent routes in Managed Agents? Can't find the DELETE.**

You can't find it because agents have no delete endpoint. Claude Managed Agents (beta, header `anthropic-beta: managed-agents-2026-04-01`) has six routes for agents, which are saved agent configurations:

```
GET  /v1/agents                       ListAgents
POST /v1/agents                       CreateAgent
GET  /v1/agents/{agent_id}            GetAgent
POST /v1/agents/{agent_id}            UpdateAgent
POST /v1/agents/{agent_id}/archive    ArchiveAgent
GET  /v1/agents/{agent_id}/versions   ListAgentVersions
```

To retire an agent, call the archive route. Archiving is permanent and leaves the agent read-only. Updates use `POST` on the agent's own path, the same path that `GET` reads from. The Python and TypeScript SDKs match this list with `client.beta.agents.create`, `retrieve`, `update`, `list` and `archive`, plus `client.beta.agents.versions.list`.